Request and response both become generic over your class when you use structured outputs in the Claude Java SDK. The built params are a `StructuredMessageCreateParams<ContactInfo>`, and the result of `client.messages().create(params)` is a `StructuredMessage<ContactInfo>`. Along the way a JSON schema is derived from the class and validated by the SDK. A single builder step triggers all of this: `.outputConfig(ContactInfo.class)`.

```java
static class ContactInfo {
    public String name;
    public String email;
}

AnthropicClient client = AnthropicOkHttpClient.fromEnv();

StructuredMessageCreateParams<ContactInfo> params = MessageCreateParams.builder()
    .model(Model.CLAUDE_OPUS_5_6)
    .maxTokens(1024)
    .addUserMessage("Extract: John Smith, john@example.com")
    .outputConfig(ContactInfo.class)
    .build();

StructuredMessage<ContactInfo> response = client.messages().create(params);
```